**Troubleshooting: a Resumable Messages response came back without a token**

*Applies to:* the Claude Messages API with Resumable Messages enabled (beta, header `resumption-2026-10-08`). The feature resumes a paused turn by means of a token in `stop_details.resumption`.

*Symptom:* The response looks cut off, but `stop_details.resumption` does not have the type `available`.

*Diagnosis:* Every response has `stop_details` when the feature is on. With no `available` token, `stop_reason` tells you which case you have.

1. **`end_turn` or a similar value.** Nothing is wrong. The turn has ended.
2. **`max_tokens`, `server_timeout` or `pause_turn`.** The resumption type is something else, such as `unavailable`. Some stops return no token, and the feature's request rules and limits cover them, alongside token lifetime, token size and the fields you may change between requests. A missing token does not mean the turn is lost: Anthropic's Resumable Messages troubleshooting guidance explains how to continue it.
3. **`model_context_window_exceeded`.** Use the same guidance for a response that has no token.
4. **`refusal`.** Do not run the response's tool calls. The resumption type may be `available_on_other_model`, because Resumable Messages lets another model take over a refused turn as a fallback.
5. **`tool_use`.** Add this response's `content` to the turn's `assistant` message, then follow the feature's rules for client tools, since earlier responses in the turn can hold tool calls too.
6. **`schema_enforcement_failed`.** This is rare. Discard the response and leave its tool calls unexecuted.

*Related symptom:* The request itself fails. The Resumable Messages troubleshooting guidance also covers fixing a failed request.